Deletion of an organization's synchronized files is covered by two separate activity types in the Claude Compliance API feed, one for the start of the deletion and one for the files having been deleted. The start is logged as `org_sync_deleting_synchronized_files_started`, while the deletion itself is logged as `org_sync_synchronized_files_deleted`. Either type can be passed to the `activity_types[]` filter:

```
GET /v1/compliance/activities?activity_types[]=org_sync_synchronized_files_deleted
```